Builders, in Claude Academy's "AI Fluency for builders" course, are product people, designers and makers. The course describes them by the scope of what they own: the full arc from customer problem to shipped solution. This description is one of the key takeaways of the first lesson, "Welcome to AI Fluency for builders", whose exercise also asks learners what they are personally responsible for shipping.